**Wait time per gate and violations in production**

A timestamp and an allow or block verdict accompany each hook decision sent to the OpenTelemetry export, which lets a team see how long work waits at any single approval gate. That waiting time gives the early signal. The later signal comes from the incident tracker, by comparing the gate violations that reached production before hooks were introduced with those afterwards. Anthropic's "The AI-native SDLC playbook" uses this pair as the leading and lagging indicators for Claude Code hooks that act as approval gates.